A skill in which one file points to a second, which points to a third, and so on, has a deeply nested reference chain, and Agent Skills advises against that structure. Supporting files such as `references/REFERENCE.md` or `scripts/extract.py` should instead be referenced from the main instructions file. The guideline is stated as keeping file references one level deep from `SKILL.md`.